**We call Claude from a dozen places in one Ruby codebase, and repeating a timeout on each call is getting tedious. Is there one central spot for it?**

Yes, the client constructor. With the Anthropic Ruby SDK, a `timeout` given to `Anthropic::Client.new` becomes the default for every request that client sends:

```ruby
anthropic = Anthropic::Client.new(
  timeout: 20 # 20 seconds
)
```

Non-streaming requests then get 20 seconds in place of the built-in 10 minutes. Check your streaming call sites before adopting it, though: the same value ends any stream from that client that runs longer than 20 seconds. A call that needs a different limit can set its own with `request_options: {timeout: ...}`.